The growth analyst at a recipe site has a question for his next planning meeting: how do the site's pages show up in search and in AI answers? The company keeps this data in Botify, and he wants to query it from Claude.

The Botify plugin for Claude includes a skill for that job, `botify-tables-sql`. It queries Botify's data warehouse, which covers crawl, logs, Search Console and AI visibility data. The queries go through the `tables_*` tools of Botify MCP, Botify's connection to AI assistants, and they are written in BigQuery Standard SQL. According to Botify's listing, the skill then puts the results to use for SEO and GEO.

Search Console and AI visibility data both sit in that warehouse, which is why this skill fits his question. He can add the plugin from claude.com/marketplace/plugins/botify.